Hobbyists upload circuit schematics to a Claude electronics explainer. The people reviewing its eval cannot check an answer without the schematic, so the developer has been appending file names to each test prompt.

The hillclimb state schema v2 offers a dedicated field. In `state.json`, the file an adapter hands to the `report.html` renderer, a test case is an `Example`, and its input artifacts are listed in the optional `attachments` array. Each entry is an `Attachment` shaped `{ kind?, ref, alt? }`, so `ref` alone is enough.

```json
"attachments": [
  { "kind": "svg", "ref": "inputs/led_blinker.svg", "alt": "LED blinker circuit" }
]
```

The transcript view renders these above the first user turn, which puts the schematic ahead of the question. Files the model wrote belong instead in the `attachments` of a `Turn`, shown below that turn's content.